Long Claude Code sessions consume fewer tokens when the conversation is compacted earlier, since each request after compaction is smaller. For that reason, current models with a native 1M context window (the Fable models, Sonnet 5 and later, Haiku 5.5, Opus 4.7 and later) compact near 400K rather than 1M under the default `auto` window. You know your session is on `auto` at 400K when Claude Code shows "This session is on auto, which now autocompacts near 400k tokens instead of 1m to lower the cost of long sessions. To opt out, run /autocompact 1m."